The tide lookup for a surf school's lesson planner is defined and named, yet the Go request will not take it. The developer collected it in a `[]anthropic.ToolParam` slice and assigned that to `Tools`.

In the Anthropic Go SDK, the `Tools` field of a Claude Messages API request holds `ToolUnionParam` values. This union has one `Of*` field per kind of tool, and a developer-defined `ToolParam` goes in `OfTool` as a pointer:

```go
t := anthropic.ToolParam{
    Name:        "get_tide",
    Description: anthropic.String("Get tide times for a beach"),
    InputSchema: anthropic.ToolInputSchemaParam{
        Properties: map[string]any{
            "beach": map[string]any{"type": "string"},
        },
    },
}
tools := []anthropic.ToolUnionParam{{OfTool: &t}}
```

The single-value form is `anthropic.ToolUnionParam{OfTool: &t}`. Anthropic-defined tools use the same wrapper with their own fields, such as `OfWebSearchTool20260318`.